A plumber who skipped setup asks for a list of overdue invoices between jobs. Nothing on record says where his business is or what currency it bills in. When those fields are absent, the currency and locale rule in Anthropic's Small Business plugin tells the skill to ask once, in one question: "Which country is the business in, and what currency do you invoice in?" The answer is stored in the `## Business context` block so that it is never asked again.

The deliverable is not blocked on storing it. If the plumber is mid-task and would rather store the answer later, the skill runs with it for this session. The rule also forbids guessing a country from a vendor. A Xero org is not automatically Australian, and a QuickBooks company is not automatically American, so the skill must read the record or ask.